Tomás is reviewing a pull request to anthropic-sdk-typescript that adds an optional feature. The author points out that no function signature changed and every check passed. Tomás notices, though, that requests now look slightly different even for users who never enable the feature.

The repository's CLAUDE.md gives him grounds to ask for changes. It states that "Runtime behavior is the contract." A runtime change that users could depend on is breaking even when no signature changes and no check sees it, so passing checks settle nothing here.

Two concrete requirements follow. With a new feature switched off, the requests, the responses, and the errors must be the same as before the feature existed. And any new implicit behavior has to ship with a way to turn it off. Tomás asks the author to restore the earlier request exactly whenever the feature is off.